Lena administers her company's outbound proxy, which strips any custom request header that isn't on an allowlist. A team is about to ship a tool that fetches its inventory of uploaded files from Claude Platform, and she needs to know which Anthropic-specific headers might travel with that call.

The call is List Files (`GET /v1/files`) in the Claude API's beta Files API. It accepts three optional headers: `anthropic-version` (a string), `anthropic-beta` (an array of `AnthropicBeta` values) and `anthropic-workspace-id` (a string). Allowing all three covers them. Authentication travels separately, as in this Claude API request:

```bash
curl https://api.anthropic.com/v1/files \
    -H 'anthropic-version: 2026-10-21' \
    -H "Authorization: Bearer $ANTHROPIC_API_KEY"
```

The equivalent request on Claude Platform on AWS sends `anthropic-workspace-id` alongside `anthropic-version`.